**Q: Our design team is tired of Claude drafts drifting off-brand across departments. Is there a worked example for fixing that, and how long does it take?**

Yes. Claude Academy has a design use case called "Encode the brand as a skill," listed at about 15 minutes. It uses Claude Cowork. A design team gathers its brand documents and asks Claude to turn them into a shared skill named /on-brand, a reusable command that applies the brand rules to content or UI it generates. The aim is for Claude output across the whole organization to stay on-brand. The walkthrough covers connecting tools such as Figma and Notion, setting a working folder, writing the prompt, refining the first draft, and sharing the skill with teammates.